**Finding the switch in a Go service**

A ferry operator's backend is written in Go. Its developer wants the timetable-checking agent to be able to write a program that spreads route checks across many agents, and she can't find where that ability is enabled.

The ability is dynamic workflows, part of Claude Managed Agents (beta, header `managed-agents-2026-04-01`). It lets an agent write workflows, which are programs that run many agents and combine their results, and start runs of them. The switch is the `workflows` setting in the agent's `multiagent` block, and the same setting turns the feature on or off. In the Go SDK the names are capitalized, so she looks for `Workflows` inside `Multiagent`. The C# SDK uses those same capitalized names, which matters to her colleague who maintains the operator's C# ticketing tool.